Anthropic's coordinated vulnerability disclosure policy sets the time window that applies to disclosing vulnerabilities. In the announcement "Updating our coordinated vulnerability disclosure policy timelines," Anthropic said it was shortening that window, which had been 90 days. The updated policy has two timelines based on severity: 30 days for high- and critical-severity issues, and 45 days for all other issues.